Stats Compass is a plugin in the Claude marketplace on claude.com. Its listing describes it as "Multiple data science tools for data loading, cleaning, visualization, and ML workflows," where ML stands for machine learning. The plugin therefore bundles several tools, and together they cover four areas of data science work: bringing data in, cleaning it, visualizing it, and machine learning workflows. The listing carries an "Add to Claude" link.